A business adapting the open-source Claude for commerce blueprint may lack some of the systems that the reference shopping or merchant agent connects to. The tools and prompt lines tied to a missing system can be made to drop out of the agent together. The way to do this is to switch that system off with the blueprint's configuration flags.